A Java service that routes to several Claude generations cannot attach a fixed thinking allowance to every request. Pre-4.6 models rely on one to think at all. On Opus 4.6 and Sonnet 4.6 it is deprecated. On Sonnet 5+, Opus 4.7+ and Fable / Mythos 5/5.1/5.2 it has been removed, and the Claude API answers with a 400. The allowance in question is `ThinkingConfigEnabled.builder().budgetTokens(N)`, so routing code should reserve it for the older models and use adaptive thinking (`ThinkingConfigAdaptive`) from 4.6 onward.